**The plan no longer prints my agent's prompt. Can I loosen access to the state backend?**

*I flagged the value as sensitive, the plan output hides it now, and a few more teammates want read access to state.*

Flagging the value didn't change what state contains. In a configuration for the Anthropic Terraform provider (beta), marking a value as sensitive hides it from plan output and does nothing more: Terraform still writes the value to state. State holds everything you configure in plain text, and that includes agent system prompts. The exception is write-only arguments, such as `token_wo` on `anthropic_beta_vault_credential`, whose values Terraform sends to the API and never stores. Decide on backend access with the understanding that each new reader can see the prompt in full.